**We need to roll out a new system prompt and tool list in the middle of compacted Claude conversations. Are we locked into the old ones?**

You're not locked in. A request after compaction can carry a different `system`, different `tools`, or another model that supports on-demand compaction, and the Claude API still accepts the compaction block. The risk falls on kept thinking: on models with preserved thinking, such as claude-opus-5-5, the change can invalidate thinking blocks in the turns you kept after the block.

To change `system` or `tools` without that loss, do it in two steps. First compact the whole conversation, so that no turns are kept. Then send the new `system` or `tools` on the next request. Compaction is a beta feature, enabled with the `compact-2026-09-04` header.